**Q: Why does Sorbet flag `message.stop_reason == :tool_use` with the `anthropic` gem?**

Sorbet has no literal types, so the Anthropic Ruby SDK declares its API enums as branded `Symbol` aliases with named constants, for example `Anthropic::StopReason::TOOL_USE` and the `Anthropic::Models::AnthropicBeta::*` family. In a Sorbet-checked file, such as the repository's typed examples, comparing an enum value with a bare symbol is reported as an error because Sorbet treats it as an always-false comparison. Compare against the constant instead:

```ruby
# Error in Sorbet-checked files
message.stop_reason == :tool_use

# Compare against the constant
message.stop_reason == Anthropic::StopReason::TOOL_USE
```